`/audit` is a slash command in Accessfy Accessibility Checker – WCAG 2.2, a Claude marketplace plugin. It checks a web page or an HTML file for WCAG 2.2 problems with Accessfy, and the scan is run at level AAA. The results cover the score, the gate level, the POUR principles, the standards and the findings.

```
/audit
```